`max_content_tokens` takes a token count and applies it to the content that the Claude API's web fetch tool places in the context. Fetched text beyond the value is truncated, which helps control token usage on large documents. Treat the number as approximate, since actual input tokens can vary by a small amount. Binary content such as PDFs falls outside the limit.

```json
{
  "type": "web_fetch_20250910",
  "name": "web_fetch",
  "max_content_tokens": 100000
}
```